An IT administrator has been asked to roll out an AI sidebar in the Office apps for the legal department. The company already reaches its models through its own cloud account, and he wants the add-in to use that route instead of calling Anthropic's API.

The README of Anthropic's claude-for-legal repository points admins in this position to separate tooling named `claude-for-msft-365-install`. It is meant for deploying the Claude for Microsoft 365 add-in against an organization's own cloud, whether that is Vertex AI, Bedrock, or an internal gateway. The tooling is not kept in claude-for-legal. It lives in the anthropics/financial-services GitHub repository, at https://github.com/anthropics/financial-services/tree/main/claude-for-msft-365-install, so that is where he should look even though his users are lawyers.